**Reference card: create, continue and replay on a Claude message thread**

Three moves cover the life of a message thread, a beta feature of the Claude Messages API (header `message-threads-2026-08-12`). The server keeps the conversation briefly, so most turns send only what is new plus the previous response `id`. The API reassembles the whole conversation before the model sees it, and the reply is an ordinary message.

| Move | `thread` value | Messages sent | `system` and `tools` |
| --- | --- | --- | --- |
| Create | `{"type": "create"}` | The full conversation | Included |
| Continue | `{"type": "continue", "previous_message_id": "<previous id>"}` | Only those since the previous response | Omitted |
| Replay | `{"type": "create"}` | The full conversation, new messages included | Included |

**Create** is the request you already send, with `thread` added. The API stores the conversation, along with Claude's reply, under the `id` of the response.

**Continue** relies on what the thread remembers. The `system` and `tools` values from the create request stay in force, so the request leaves them out. Every response has a new `id`, and the following turn points at that one.

**Replay** is the recovery move. A continue request that the API can no longer serve returns a 404 error with the code `thread_not_found`. Start over with a new create request and continue from the `id` it returns.

Replay needs the complete history, which is why the application remains the source of truth and keeps its own copy of every message. Build the replay path from the start. Neither a create response nor a continue response reports whether that turn was stored, and the next continue request is the first place you learn it.